**Q: I'm fairly new to the Agent SDK. In my TypeScript app, users sometimes skip a question that comes through `AskUserQuestion`. Can I report it as skipped, and how do I know that's supported?**

You can mark a skipped `AskUserQuestion` question with `unanswered`, as long as the Claude Code CLI behind your session supports it. Support is announced through a capability, a string in the `capabilities` array of the TypeScript Agent SDK's init message, `SDKSystemMessage`. The one to look for is `ask_user_question_unanswered_v1`.

```typescript
if (message.type === "system" && message.subtype === "init") {
  const canMarkUnanswered =
    message.capabilities?.includes("ask_user_question_unanswered_v1") ?? false;
}
```

Claude Code advertises this capability in v2.1.312 or later. Checking the array is preferable to comparing `claude_code_version` strings yourself.